**Deleting a Slack channel where Claude worked**

A cancelled product left behind a public Slack channel, and Bea, the project manager, deleted it. Weeks later she learns that some notes Claude took from that channel still exist.

Claude Tag, which is Claude working in Slack, ties most but not all data to a channel. Deleting the channel deletes its sessions and transcripts, including earlier sessions Claude had archived there. It also deletes the channel memory and the channel's scope (its instructions and access settings) with the routines and artifacts that belong to it.

What Bea found are workspace notes. Notes Claude saved for the workspace from a public channel aren't tied to that channel, and anything created under the workspace scope instead of the channel's own is separate too. Both stay until someone deletes them or the workspace is disconnected.